Last month a site reliability engineer finished moving his team's builds onto a new architecture. Nobody has touched the incident playbooks since, so he assumes they need no retesting.

Anthropic's On-Call Kit, an unmaintained reference implementation, says otherwise in `eval/replay.md`. Its replay evaluation grades the playbooks by re-running resolved incidents through them, and it calls the run after major infrastructure changes "the one teams forget." A migration, a replaced tool or a new architecture all count as such a change. The kit's reason is that "playbooks rot when the system changes underneath them even if no one edited a word."

The choice of test cases matters for this run. The kit says to use incidents from after the change, so the engineer should pick resolved incidents that happened on the new architecture, not ones from the system he just retired.